An intern made two small edits, one to a default setting and one to an automation file, and asks whether she must rebuild and redeploy the whole system. In Anthropic's archived riv2025-long-horizon-coding-agent-demo, two kinds of change need neither a Docker image rebuild nor a CDK deploy of the infrastructure, and hers are those two.

Her first edit changed an environment variable default in the `Makefile`. That is applied to the runtime with one command:

```bash
make update-runtime-env
```

This command replaces all environment variables, so a new variable added to the `launch` target but not to `update-runtime-env` gets wiped on the next update.

Her second edit is under `.github/workflows/`. GitHub Actions picks up workflow files from `main`, so the change needs no further command once it is on that branch.